A support engineer handles tickets from three teams that run Claude Code with AWS, Google Cloud, and Microsoft Foundry respectively. She is sorting their pasted errors into a triage sheet and wonders whether each provider needs a separate category.

One category covers these messages, because the Claude Code error reference lists them all as authentication errors:

- AWS: `AWS credentials expired or invalid`, `AWS authentication failed`, `Could not load AWS credentials`
- Google Cloud: `Google Cloud credentials expired or invalid`, `Google Cloud authentication failed`, `Could not load Google Cloud credentials`, and `Could not load the default credentials` on Google Cloud's Agent Platform
- Microsoft Foundry: `Microsoft Foundry authentication failed`

One similar-looking message is routed elsewhere. `Could not load Azure credentials` points to the topic "Foundry credentials not loading" instead of Authentication, so she gives it a separate row.